A wine shop's nightly job has a hosted agent write tasting notes for new bottles. Its developer wrote a single exit for the code that listens to the run: leave when the agent goes quiet with nothing left to ask. She wonders whether a run can end in some other way that this check would miss.

It can. In Claude Managed Agents each run is a session, and a client reading the session's event stream has two break conditions:

1. `session.status_terminated` arrives. The loop ends.
2. `session.status_idle` arrives with a `stop_reason` other than `requires_action`. The loop ends here too.

Her code covers the second case and lacks the first, so she adds a branch that breaks on `session.status_terminated`. An idle event whose `stop_reason` is `requires_action` is not an exit, and the loop keeps reading after it.